# Pre-adoption checklist: can this project use client-side fallback?

Five yes-or-no checks settle whether an application can use client-side fallback, the Claude SDK middleware that resends a refused request to another model from a list you supply. Middleware here means code that runs around each request.

**1. Does the traffic go through the Messages API?** No other API has the feature. Managed Agents are excluded, and an application built on them handles the refused turn separately.

**2. Is the code written against an SDK that has the middleware?** Seven do: Python, TypeScript, C#, Go, Java, PHP and Ruby.

**3. Can the project accept a beta feature and call beta methods?** Client-side fallback is in beta, and the calls that its middleware handles are those to the SDK's beta Messages methods. In Python, examples are `client.beta.messages.create` and `client.beta.messages.stream`.

**4. Is the model supported?** Grouped by family, the supported IDs are:

| Family | Model IDs |
|---|---|
| Fable | `claude-fable-5-2`, `claude-fable-5-1`, `claude-fable-5` |
| Mythos | `claude-mythos-5-2`, `claude-mythos-5-1`, `claude-mythos-5` |
| Opus | `claude-opus-5-6`, `claude-opus-5-5`, `claude-opus-5` |
| Sonnet | `claude-sonnet-5-6`, `claude-sonnet-5-5` |
| Haiku | `claude-haiku-5-5` |

**5. Is the platform supported?** The feature is offered, in beta in every case, on the Claude API, Amazon Bedrock, Amazon Bedrock (bedrock-runtime), Claude Platform on AWS, Microsoft Foundry, and Claude Models on Google Cloud in both its Anthropic managed and Google managed forms.

A Ruby service that calls `claude-sonnet-5-5` through beta Messages methods on Microsoft Foundry passes all five checks. The same model running inside Managed Agents fails the first one.